Reducing manual effort and avoiding expensive errors are the routes to cost savings from AI agents, and enterprises are especially well placed to capture those savings at scale, according to one survey report. In its data, 40% of enterprises expected cost savings within 12 months, versus 27% of mid-market companies and 31% of startups and SMBs (small and medium-sized businesses). Enterprises also led in expecting higher quality or accuracy of outputs, at 43% against 34% of mid-market companies and 33% of startups and SMBs. The study is the 2026 State of AI Agents Report.